A refusal and a rejection are two different decisions that Anthropic's directory can make about a plugin submitted through the developer portal (claude.ai/directory/manage). A refusal is the narrower one and stops a single version of the plugin. A rejection stops the submission itself, and it stays stopped until the developer resubmits. Both kinds of decision can be appealed by a developer who thinks the directory got it wrong, using **Appeal this decision** on the plugin's page.